Log messages from a virtual classroom app are piling up, and the QA tester reviewing them wants to label each one by where it came from. The app is built in Unreal and uses the Zoom Meeting SDK. Some entries record what a student clicked, and others report things coming back from lower down.

A reference flow in the partner-built Zoom plugin for Claude pairs each stage of a Meeting SDK integration in Unreal with a signal, and those pairs can serve as his labels. Player actions feed into Unreal Gameplay/UI. The Unreal Wrapper, which adapts methods for Blueprint and C++, produces wrapper events. Native callbacks come from the Meeting SDK Core, and meeting state comes from Zoom services.

He files a student's click under player actions, the one signal of the four that enters the flow as input. The remaining entries go under wrapper events, native callbacks or meeting state, according to the stage that produced them.